**`list_sessions()` ordering in the Python Agent SDK**

`list_sessions()` in the Python Agent SDK returns past sessions sorted by `last_modified` in descending order, which puts the newest session first. Combined with `limit`, that order selects the most recent sessions. The loop below prints the display title and ID of a project's 10 most recent sessions. When `directory` is left out, the function searches across all projects.

```python
from claude_agent_sdk import list_sessions

for session in list_sessions(directory="/path/to/project", limit=10):
    print(f"{session.summary} ({session.session_id})")
```